**Q: A reviewer flagged my browser use executor because its handler table is keyed on the tool's `name`. What's wrong with that?**

Names alone can collide. The member tools of Claude's browser use toolset (`browser_toolset_20260801`) have names like `navigate` and `type`, and a custom tool in the same request may share one of them. A custom `navigate` for your app's menus, for example, could be sent to the browser handler by mistake. Dispatch each `tool_use` block on the pair (`toolset_name`, `name`), where browser members carry `"toolset_name": "browser"`. In Python:

```python
for block in response.content:
    if block.type != "tool_use":
        continue
    if block.toolset_name == "browser" and block.name == "navigate":
        print("browser navigation to", block.input["url"])
```

Send blocks from your other tools to their own handlers.